**`enableAllProjectMcpServers` and `enabledMcpjsonServers` in an untrusted folder (Claude Code)**

`enableAllProjectMcpServers` and `enabledMcpjsonServers` are Claude Code settings that approve the Model Context Protocol (MCP) servers a project defines in `.mcp.json`. When either one is committed to the project's `.claude/settings.json` and the folder is untrusted, `claude mcp list` and `claude mcp get` ignore it. The server is then neither connected nor health-checked, and it keeps the `⏸ Pending approval` status. To trust the workspace, start Claude Code inside it and accept the workspace trust dialog:

```bash
claude
```